"Waiting on access approval" has sat on the roadmap of a live customer-interview copilot for weeks. The team wants quicker replies from Claude Opus 5.5, and one client needs the product served through Microsoft's cloud.

The blocker is out of date. On October 15, 2026, fast mode left research preview for Claude Opus 5.5, and requesting access stopped being necessary. The model also received a default fast mode rate limit in the Start, Build, and Scale usage tiers.

The same day, fast mode for Claude Opus 5.5 became available on Claude in Microsoft Foundry, for deployments hosted on Azure, so the team should confirm that the client's deployment is Azure-hosted. The change was specific to this model: fast mode for Claude Opus 5 and Claude Opus 4.8 remained in research preview.